**Runbook entry: a self-hosted Managed Agents worker was killed mid-session**

*Applies to:* Claude Managed Agents (beta) environments of type `self_hosted`, served by the Python, TypeScript or Go `EnvironmentWorker`, with memory stores attached to sessions.

*Background:* The worker downloads each attached memory store into `/mnt/memory/<store-name>/` and syncs it on an interval. An orderly teardown removes that directory's contents for the session. A kill prevents the removal.

**Step 1: look under `/mnt/memory/`.** Expect the dead session's working copy to still be on disk, because a killed worker leaves it behind. It sits on infrastructure you control, so clearing it falls to you.

**Step 2: remember what you are deleting.** These files are a copy. The memory store itself, together with its version history, is still hosted by Anthropic.

**Step 3: check who else can see the leftover files.** On a filesystem used by more than one session, permissions and isolation between sessions are the operator's responsibility. Confirm that a later session cannot read or alter what the killed one left, and correct the permissions if it can.

**Step 4: review the logs the session produced.** Commands and file operations ran in your container, so their output may have been written to your logging system. Anthropic cannot enforce retention on tool output after it reaches your infrastructure. How long those logs are kept and what is redacted from them is decided and carried out on your side.

**Step 5: restart the worker.** Start `EnvironmentWorker.run()` again so that it resumes long-polling Anthropic's work queue. The connection is outbound-only, so no inbound access needs restoring.